`content` in a progress update has three ingredients: the job ID, wording that says the work is still running, and output that the application hasn't sent before. A progress update is a later `tool_result` with `status: "running"` for a slow call, part of async tools on the Claude Messages API. An example value:

```text
Job 12: 120 of 228 tests done so far. FAILED test_login
```

`Job 12` identifies the work, "so far" shows that it continues, and the failure is new output. Earlier output is not repeated.